**Where Claude's file transfers with connectors work**

File transfers with connectors, the beta feature that lets Claude send files to connected apps and save files from them, work in two groups of places. The first is chats in the new Claude experience on the web, Claude Desktop, Claude for iOS, and Claude for Android. The second is Claude Code in the terminal, in VS Code, and on the web. Three contexts are excluded: incognito chats, scheduled tasks, and Claude Code sessions started with Remote Control.